**`stop_details` on `SessionStatusIdle` (Managed Agents, Rust)**

`stop_details` is an optional field of the `SessionStatusIdle` event, which a Claude Managed Agents session (beta) emits when it goes idle. In the Rust SDK it reports an early stop, such as a refusal. Since it may be absent, read it with `if let Some(details)`, then call `details.kind()` to get the kind of stop.

```rust
use anthropic::types::beta::sessions::events::BetaManagedAgentsStreamSessionEvents as Event;

if let Event::SessionStatusIdle(idle) = event {
    if let Some(details) = &idle.stop_details {
        eprintln!("Stopped early: {}", details.kind());
    }
}
```